Adding or removing an MCP (Model Context Protocol) server at `user` or `local` scope in Claude Code requires the lock on `~/.claude.json`. A command such as `claude mcp add` tries for that lock for roughly 10 to 20 seconds by default and then fails. To give it more time, set a millisecond value in `CLAUDE_CODE_CONFIG_LOCK_WAIT_MS`, which needs Claude Code v2.1.318 or later. The variable cannot make the command give up sooner, as shorter values have no effect.

```powershell
$env:CLAUDE_CODE_CONFIG_LOCK_WAIT_MS = "45000"
```